# How to Give Credentials to a Local MCP Server

These steps apply to Model Context Protocol (MCP) servers that your MCP client launches on your own machine.

1. **Stop exporting secrets globally.** A locally launched server may inherit the environment of whatever started it. Cloud credentials and API tokens exported in your shell profile are therefore potentially readable by every server you run.

2. **Pass each secret to one server.** Use the per-server environment configuration in your client's config file, so that a server sees its own credentials and no others.

3. **Issue a separate, narrow token for each server.** Choose the smallest scope that works. For a server that works with one repository, that means a fine-grained access token limited to that repository instead of your account-wide token. If such a token leaks, the damage is contained and you can revoke it. Never reuse a personal broad-scope token across servers.

4. **Keep long-lived secrets out of plaintext.** Client configuration files sit at a known, predictable location on disk. Where your client supports referencing the operating system's secret store, prefer it: macOS Keychain, Windows Credential Manager, or the freedesktop Secret Service on Linux.

5. **Optionally, replace static tokens.** A secrets manager or broker can issue short-lived credentials at the moment the server launches, which isolates credentials more strongly than a static token does.

6. **Rotate on removal.** If you decide to remove a server, rotate anything it held.

The minimum version of this procedure is one narrowly scoped token per server, delivered through that server's own configuration entry.